The unthreaded fallback is what hand-written code sends once a conversation stops using a message thread, the Messages API beta for server-stored conversations. Each turn becomes a plain Messages request with `system` and the entire history plus the new messages. Neither the `thread` field nor the `message-threads-2026-08-12` beta is included. In Python, with `SYSTEM` as the system prompt and `history` as your own copy:

```python
reply = client.beta.messages.create(
    model="claude-opus-5-6", max_tokens=16000, cache_control={"type": "ephemeral"},
    system=SYSTEM,
    messages=history + new_messages,
)
```